**`AnthropicBetaMCPClient2025_11_20` (Go SDK constant)**

`anthropic.AnthropicBetaMCPClient2025_11_20` is the `Betas` value for the MCP connector, the beta Claude API feature that takes MCP servers and their tools in a request. In Anthropic's Go SDK it is sent through `client.Beta.Messages.New` with `anthropic.BetaMessageNewParams`:

```go
response, err := client.Beta.Messages.New(ctx, anthropic.BetaMessageNewParams{
    Model:     "claude-opus-5-6",
    MaxTokens: 16000,
    Betas:     []anthropic.AnthropicBeta{anthropic.AnthropicBetaMCPClient2025_11_20},
    // MCPServers, Tools, Messages ...
})
```

The request also needs an `MCPServers` entry and a `BetaMCPToolsetParam` that names the same server.